**Q: `web_search` and `web_fetch` on self-hosted Claude Managed Agents: on or off out of the box?**

Off, both of them. A self-hosted Claude Managed Agents server gives agents no access to either tool until the operator turns web tools on in the server's settings file and applies the change.

After that, agents can search the web with `web_search` and read pages with `web_fetch`. Both tools do their work through your inference provider. Weigh one consequence before you flip the setting: a search query or a fetched URL can contain text from a session. That text can reach the search service that your inference provider uses, and it can reach the sites that an agent reads.